Better response quality and reliability were the purpose of an exclusive supply contract with Park Young Sa, which Anthropic's case study calls South Korea's leading legal publishing house. The publisher's expert legal content was expected to deliver that improvement. A second measure, a citation appropriateness evaluation feature, was implemented to mitigate AI hallucination. The company that took both steps is Law&Company, the developer of the Claude-powered legal assistant SuperLawyer.